Someone who asks Claude how a project is going may want to act on the answer as well as read it. Claude can open the person's Asana board right in the chat, where tasks can be checked off and statuses updated while the conversation carries on in the same place. Analytics dashboards and design tools can appear the same way, as live apps in place of text-only replies. The connectors that provide this in Claude are called interactive connectors, and only some connectors have the capability.